**Q: Nothing changed in our deployment, but a Sign in with Claude refresh that worked yesterday returns `invalid_grant` today. Could the user have caused that from their side?**

Yes. Two actions on claude.ai can produce it. The user might have unlinked your app, which is done in **Settings > Account** under **External apps you signed in to with Claude**. Or they might have clicked **Log out of all devices**. A refresh token that has expired or been replaced gets the same error, so a user action isn't the only explanation. In each case, Sign in with Claude (beta) apps treat the user as signed out and send them to sign in again with offline access. When tokens are stored on each device, the user should start that sign-in, since it ends their tokens on other devices.